# How to go from "Finish setup" to activation

Use these steps after registering a Google Cloud Storage bucket through the Admin API for customer-owned storage, an Enterprise Frontier Safeguards feature in beta. They build the real bucket from a Terraform file that the Claude Console supplies.

**Fetch the file.** Open the Data retention page in the Claude Console and select **Organization** at the top. Confirm that you are in the Anthropic organization that registered the bucket. Beside the bucket, click **Finish setup**, select **Terraform**, type your Google Cloud project's ID, and save `customer-bucket-setup-gcs.tf` into an empty folder. The same dialog displays both `terraform` commands filled in with your values.

**Run the commands in that folder.** Sign in, enable three services, then initialize and apply:

```bash
gcloud auth login
gcloud auth application-default login
gcloud services enable storage.googleapis.com --project acme-claude-storage
gcloud services enable cloudkms.googleapis.com --project acme-claude-storage
gcloud services enable iam.googleapis.com --project acme-claude-storage

terraform init
terraform apply \
  -var "project_id=acme-claude-storage" \
  -var "project_number=123456789012" \
  -var "organization_id=8a3f2c1e-5b7d-4e9a-a1c6-2f4e8d0b7c35" \
  -var "bucket_name=acme-claude-retention" \
  -var "region=us-east5"
```

**Read the plan before answering.** On the first apply, Terraform pauses at `Enter a value:`. Type `yes` only when the summary is exactly `Plan: 42 to add, 0 to change, 0 to destroy.` For any other summary, type `no`, download the file again on top of the old copy, and rerun `terraform init` and `terraform apply`. A plan that still doesn't match is a matter for your Anthropic account team.

**Wait, then activate.** The grants that the file creates take 10 minutes to become effective. Once that time has passed, activate the bucket through the Admin API. Teams following the Claude Console route wait the same 10 minutes, click **Test setup**, and watch for **Ready**.